How many tokens did that answer use? A developer writing a homebrewing helper for the terminal wants Claude's advice on a stuck fermentation to print progressively, followed by one line with the output token count.

With the beta Anthropic Rust SDK, this takes one loop and one call after it. `try_next()` yields the next streaming event until none remain, and `text_delta()` returns an optional piece of new text, so the `if let` prints only when an event has some. Because the stream was opened with `accumulate()`, `final_message()` returns the finished message, and the count is in `usage.output_tokens`:

```rust
let mut stream = client.messages().create_stream(params).accumulate().await?;
while let Some(event) = stream.try_next().await? {
    if let Some(text) = event.text_delta() {
        print!("{text}");
    }
}
let message = stream.final_message().await?;
println!("\n{} output tokens", message.usage.output_tokens);
```